**Q: PopHIVE plugin: where do its numbers come from?**

They come from several sources. PopHIVE is a Claude plugin that provides US public health surveillance data from the Yale School of Public Health, and its listing in the Claude marketplace says that its signals are synthesized from CDC systems, Epic Cosmos, wastewater monitoring and Google Health Trends. The listing ends that list with "and more", so these four are named examples and not the complete set of inputs.